**Onboarding handout for store operations staff**

Our merchant portal uses an agent adapted from Claude for commerce, an open-source blueprint for commerce agents on Claude. This handout explains what to ask it for and how its proposals take effect.

**Seeing what needs attention.** The daily digest surfaces items such as low stock, slow movers, and order exceptions. For performance questions, the agent explains why a metric moved, identifies the segment behind the movement, and reports pace against a comparable period. Where the optional analysis delegate is in use, its queries are read-only and limited by a time and size budget.

**Getting work drafted.** You can ask for three kinds of help:

1. Better listing content or catalog data fixes, based on material you supply.
2. Price change and promotion recommendations, which stay inside the store's guardrails and include a margin preview.
3. Marketing campaign drafts covering audiences, placements, and budget.

**Making a change real.** Nothing the agent proposes is written directly. A listing update, price change, inventory action, promotion, or campaign is held as a staged change, identified by an ID the server generates, and you review it on a preview card. It applies only once a person approves it outside the conversation. Replying "yes, go ahead" in chat approves nothing.

**Where the approval happens.** That depends on the runtime behind the agent:

| Runtime | Approval mechanism |
| --- | --- |
| Messages API | A button in the merchant portal |
| Claude Agent SDK | A confirmation prompt in the console |
| Claude Managed Agents | An always-ask permission policy on the apply tool |